A translator-tools company is writing onboarding notes for new engineers. One draft step says, "Set up your own place for agents to run and generate its key." The first hire to follow the notes can't complete that step.

The company runs a self-hosted Claude Managed Agents server with single sign-on, where a caller's role comes from the groups in their identity-provider token. The new hire has the `developer` role. With `developer` or `user`, a caller can list environments, read them, and run sessions in them.

Creating, changing, and deleting environments, and creating their keys, is limited to the `admin` role and the server API key, the shared administrator credential. The notes should tell new engineers to choose an environment from the list and run sessions in it, and to ask an administrator when they need a new or changed environment.